Before a branch manager in a library consortium picks a Claude role for a new cataloguer, she wants a plain summary of what that role permits. The consortium's developer has been pasting screenshots of settings into emails.

For a Claude Enterprise organization, the Admin API supplies this data. Call `GET /v1/organizations/rbac_roles/{rbac_role_id}/permissions` with an Enterprise Admin API key that has the `read:members` scope. Claude Console organizations have no custom-role endpoints.

The response lists `rbac_role_permission` rows, and each row has two parts. The `resource` is what the permission applies to, one of five kinds: the organization's product features, a connector tool, a connector OAuth scope, one connector, or every connector. The `action` is what the role may do with that resource.

A summary can group rows by resource. An `organization` row with `capability_access_all` or `capability_access_all_ga` is an unexpanded blanket grant and deserves its own explanation.